Oluwaseun keeps his lab's Claude Code plugins in a folder on his laptop and added that folder as a marketplace by its local path. His analysis plugin requires `~2.1.0` of a helper plugin, and he wonders whether he has to push everything to a remote host before that version range can select a release.

He doesn't, provided the folder is a git repository. For a plugin that the marketplace references by a relative path, a marketplace added as a local folder path resolves version constraints against that folder's git tags. Tags follow the pattern `<plugin-name>--v<version>`, so he can create one directly:

```bash
git tag secrets-vault--v2.1.0
```

Tagging by hand means keeping the `version` in `plugin.json` and in the marketplace entry in sync himself.

A local folder that isn't a git repository has no tags. In that case Claude Code installs the dependency from the folder's current contents instead.